Many job ads never mention pay, so the developer of a job board let the salary field be left out of extracted records. Now some ads that plainly state a salary come back without one.

The board calls `claude-sonnet-5-6` on the Claude API with structured outputs, the feature that makes Claude's JSON follow a supplied schema. Dropping a property from the `required` list is an unreliable way to cope with missing data there, because `claude-sonnet-5-6` might skip an optional property even when the ad contains a value for it. The recommended design is a required property that accepts `null`: put `salary` back in `required` and allow `null` as its value. Both halves matter. If the property is required but can't be `null`, the model might invent a figure for ads that give none.